# Briefing for Workspace Admins: Supersei CRM and Claude

**What is the product?** Supersei CRM is a connector in the Claude marketplace for Supersei, which its listing presents as a sales CRM built around teams that live on WhatsApp and the phone.

**Whose authority does Claude use?** The connected user's. Claude reads and runs the Supersei workspace on behalf of that person, as that person, with exactly that person's permissions.

**What can staff ask for?** Requests are made in plain language. Typical lead work includes finding leads that have gone quiet, opening the full timeline of a lead, and creating or updating leads with the workspace's custom fields. Users can also have Claude assign owners, move leads between pipeline stages, write notes and schedule follow-up tasks.

**What do managers receive?** They get reviews that come ready-made for the standup, the end of the day and the week.

**What can an admin manage?** The listing names six areas: pipeline stages, custom fields, scoring rules, roles, users and workspace settings.

**Do the tools extend to organisations and billing?** Yes. Organisation tools in the list include `create_organisation`, `change_organisation_plan` and `change_organisation_admin_email`. Billing and commerce names include `create_billing_checkout`, `cancel_subscription`, `create_coupon` and `create_order`. Three further entries are `add_product_feature`, `add_knowledge` and `add_ticket_comment`.